An online store's order support service already sends traces to an observability platform through OpenTelemetry. The traces show nothing for calls to the Claude API, so the developers have been wrapping each call in a stopwatch to see it on their timeline.

The Anthropic C# SDK supports OpenTelemetry tracing. A span is one recorded operation within a trace, and the SDK emits a span for each request that it sends. The condition is that the application adds the SDK's sources to its OpenTelemetry tracer provider with this call:

```csharp
AddSource("com.anthropic.sdk.csharp*")
```

The string includes the trailing asterisk. Once the order support service includes this call in its tracer provider setup, every request the SDK sends produces a span, and the team no longer needs its own wrappers to make Claude API requests visible in traces.